**Why can't I loop over the Activity Feed response directly? Isn't it a list?**

*I called `GET /v1/compliance/activities` on Claude's Compliance API and treated the body as an array of events.*

The body is a JSON object, and the array sits one level down. A successful response has four members: `data`, which is the array of `Activity` records, plus `has_more`, `first_id`, and `last_id`. Iterate over `data`.

A response holding a single record looks like this, with the record trimmed to two of its fields:

```json
{
  "data": [
    {
      "id": "activity_01DeFgHjKmNpQrStUvWxYzAb",
      "type": "claude_chat_created"
    }
  ],
  "has_more": true,
  "first_id": "activity_01DeFgHjKmNpQrStUvWxYzAb",
  "last_id": "activity_01DeFgHjKmNpQrStUvWxYzAb"
}
```

Even with `limit=1`, `data` is still an array.